A database-maintenance agent should check before running risky actions. By day an engineer clicks yes or no, and overnight nobody is watching. The developer wants one loop that handles both and answers each request once.

In Claude Managed Agents (beta), a tool-use event that needs approval has `evaluated_permission` equal to `"ask"`. With the Python SDK, this runs in the session stream loop for each tool-use event, where `confirmed` is the set of IDs already confirmed in this session:

```python
if event.evaluated_permission == "ask" and event.id not in confirmed:
    confirmation = {
        "type": "user.tool_confirmation",
        "tool_use_id": event.id,
        "result": "allow" if approve(event) else "deny",
    }
    client.beta.sessions.events.send(session.id, events=[confirmation])
    confirmed.add(event.id)
```

The developer writes `approve()`. It asks a person or applies a rule, and it denies when unattended. Subagent requests are cross-posted to the session stream, so the loop handles them too.